**How the Python client came to space out its retries**

Waiting progressively longer between repeated attempts at a request is known as exponential backoff. Anthropic's Python client moved its retries to that pattern on 2023-11-08, and the release that made the change was anthropic-sdk-python 0.6.0. It followed earlier retry work in the Anthropic Python SDK, where version 0.3.14 (2023-10-11) had added retrying on 408 Request Timeout.